**The empty `<available_skills/>` block in Agent Skills**

An empty `<available_skills/>` block is what an XML skill catalog would look like if an agent found no Agent Skills, and it should not be shown to the model. When discovery turns up nothing, the agent omits both the catalog (the list of available skills) and the behavioral instructions (the short text on how to load them). It also refrains from registering a skill activation tool that has no valid options. Either the empty block or the optionless tool would confuse the model.